**Q: What comes back after a successful service account update on the Claude API? I want to log the result.**

`POST /v1/organizations/service_accounts/{service_account_id}` (Update Service Account) returns a `ServiceAccount` object, which represents a named non-human identity in your organization. An example 200 response looks like this:

```json
{
  "id": "svac_01SDCCSbTxrXDpWc1phhtcfK",
  "archived_at": "2019-12-27T18:11:19.117Z",
  "archived_by_actor_id": "archived_by_actor_id",
  "created_at": "2024-10-30T23:58:27.427722Z",
  "created_by_actor_id": "created_by_actor_id",
  "description": "description",
  "name": "ci-deploy-bot",
  "organization_role": "admin",
  "type": "service_account",
  "updated_at": "2024-10-30T23:58:27.427722Z",
  "updated_by_actor_id": "updated_by_actor_id"
}
```

The object carries a timestamp and an actor ID field each for creation, update and archival, alongside `id`, `type`, `name`, `description` and `organization_role`. For a log entry, `updated_at` and `updated_by_actor_id` are the update-related fields. The archive values shown are only sample data, since updating an archived account returns 400.